# Code review: Read deny rules for a monorepo in Claude Code

A pull request adds `.claude/settings.json` at the repository root, with deny rules that block Claude from opening certain files:

```json
{
  "permissions": {
    "deny": [
      "Read(./**/dist/**/*)",
      "Read(./**/build/**/*)",
      "Read(./**/*.generated.*)",
      "Read(./**/vendor/**/*)"
    ]
  }
}
```

**On the choice of mechanism.** Claude Code's content searches already honor `.gitignore` by default, so ignored paths like `node_modules/` don't appear in search results. Our vendored SDK and generated code are checked in. `Read` rules under `permissions.deny` are the right way to keep Claude out of them.

**On the pattern endings.** Keep `/**/*` on the directory rules and don't shorten it to `/**`. The longer form covers a directory's contents while leaving out the directory itself, so `ls dist` and `cd build` continue to work.

**On placement: change requested.** Committing the file shares the rules with everyone in the repository, and the root is correct for people who start Claude there. Some of us launch from `packages/api/`, and `.claude/settings.json` isn't inherited from parent directories. Please commit the rules in each package's `.claude/` as well.

**On the description.** The claim that Claude "can never see" these files overstates the effect. The rules cover the built-in file tools. In Bash they can cover file commands that Claude Code recognizes, such as `cat` and `head`, when a denied path is an argument, plus the target of a redirection like `< file`. Filtering of built-in Grep and Glob results is best-effort. A Bash `grep -r` or `find` across a directory holding denied files will include them in its output.